"What's the ID of the latest file, and how big should it be?" A developer at a crop-planning software company has been asking a colleague by chat before every client check.

The Claude API answers this directly. Anthropic publishes its zero data retention (ZDR) eligibility list in versions, and one Python SDK call finds the newest for the `efs_edc_20261119` policy:

```python
client = anthropic.Anthropic()

page = client.beta.user_profiles.eligibility_lists.list(
    policy="efs_edc_20261119",
    limit=1,
)

for version in page.data:
    print(version.id, version.file.size_bytes, version.file.sha256)
```

`version.id` identifies the file to download, while `version.file.size_bytes` and `version.file.sha256` are what the downloaded file is checked against. Each entry also has a `type` of `eligibility_list`, a `policy` and a `created_at` timestamp, and the response carries `next_page`. The call works only on the Claude API and needs the `platform-efs-attestation-2026-11-05` beta, which the SDK sends.